**When `WorktreeRemove` fires: interactive and background sessions**

The Claude Code `WorktreeRemove` hook handles cleanup of worktrees (isolated working copies) that a `WorktreeCreate` hook made. Its triggers include these four situations:

- You exit an interactive worktree session and choose removal when prompted.
- You exit an interactive worktree session you haven't named, no changed or untracked files are found, and Claude Code removes the worktree with no prompt.
- During a session you ask Claude to exit and remove the worktree, and Claude does so with the `ExitWorktree` tool.
- You delete a background session that runs in the worktree.